A Compliance API delete that could not run leaves everything as that call found it, but this does not prove the project is intact, because earlier calls may have removed some sessions or the whole project. The situation arises with `DELETE /v1/compliance/apps/projects/{project_id}` for a project in the new projects experience and with `DELETE /v1/compliance/apps/chats/files/{claude_file_id}` for a file in such a project. The response is a 503 `overloaded_error` saying "The delete was not run, and nothing was deleted.", and its `error.details.error_code` is `deletion_not_run`.